Ingrid wants a marker in her terminal when a request in Claude Code gets very large. A colleague suggested the same marker would tell her the conversation is nearly full, and she is not sure that's right.

The Claude Code status line runs her script with session JSON on stdin and displays the output in a bar at the bottom. One field, `exceeds_200k_tokens`, is a boolean saying whether the total token count of the most recent API response, with input, cache and output tokens combined, exceeds 200k. The threshold is fixed regardless of the actual context window size, so it marks the 200k line and nothing else. For fullness relative to the window, she should read `context_window.used_percentage`.

```bash
#!/bin/bash
jq -r 'if .exceeds_200k_tokens then "over 200k tokens" else "200k or under" end'
```